To find out who created a Claude Managed Agents (beta) session, when it was created, which agent it runs, what status it has, or how many tokens and how much cost it has accrued, look at the workspace-wide list in the Claude Console. That list is the Sessions page (`platform.claude.com/sessions`). From there a Developer or an Admin, the only roles with access, can select an entry and open the session viewer.